Rosa runs operations for a small logistics firm whose systems live in Microsoft's cloud. She uses Claude for drafting and analysis, and she wonders whether there is a ready-made way to give it tooling for that cloud.

The Claude marketplace on claude.com has a plugin for this, called Azure MCP Server. Its listing describes it in one line: "Provides Model Context Protocol (MCP) integration and tooling for Azure." The abbreviation MCP stands for Model Context Protocol, the specification that the server implements to connect AI agents with Azure services.

To get it, Rosa opens the Azure MCP Server page in the marketplace's plugins area and selects "Add to Claude," a link that opens in a new tab.